**payroll-prep: the same submit rule in QuickBooks Payroll**

The payroll-prep skill in Anthropic's Small Business plugin applies its stage-but-don't-submit rule to QuickBooks Payroll just as it does to Gusto. Under that rule Claude prepares the payroll run, tells the owner it is ready, and leaves submission to the owner. The skill states that "having write access to a payroll system is not permission to run payroll," and adds that reversing a run in QuickBooks Payroll is no easier.